Code review on a museum audio-guide scriptwriter flagged a missing piece: the pull request turns on quicker Claude output but contains nothing for "too many requests" responses. The author wonders whether a wait-and-retry wrapper must be written first.

The Anthropic SDK already covers the common case. Fast mode, requested with `speed: "fast"` on a supported model such as Claude Opus 5.5, has a dedicated rate limit, and exceeding it returns a `429` error with a `retry-after` header. The SDK waits for the delay in that header and then retries, up to two times by default, with no extra code.

Those waits tend to be brief. Fast mode rate limits use continuous token replenishment, so their `retry-after` delay is typically short and requests succeed once capacity is available. A different retry count is set through `max_retries` in the Python SDK.